**Self-test: optional fields, delegation and retention in Claude Managed Agents**

Answer these five items about Claude Managed Agents (beta) before reading the key. An agent here is the reusable, versioned configuration that sessions reference by ID.

1. Which fields must an agent definition contain?
2. An agent is created without `description`, `skills`, `mcp_servers`, `multiagent` or `metadata`. What does the create response show for them?
3. A developer sets `multiagent` with the `multiagent_20261001` type, wanting subagents only. What else is active?
4. Where does a label such as an internal team name belong, and where does domain-specific context belong?
5. What happens to a transcript after a session's work is done?

**Answer key**

1. Just two: `name` and `model`. The model is either an ID string such as `"claude-opus-5-6"` or an object such as `{"id": "claude-opus-5-6", "speed": "standard", "effort": "high", "inference_geo": "global"}`.
2. `description` and `multiagent` are `null`, as is `archived_at`. `skills` and `mcp_servers` are `[]`, and `metadata` is `{}`. If the pre-built toolset was included, its entry gains `"default_config": {"permission_policy": {"type": "always_allow"}}`.
3. Dynamic workflows. With that type they are on unless disabled. The `multiagent` field is how an agent hands work to other agents, as subagents or in dynamic workflows, and it can optionally let the agent consult an advisor model.
4. The label goes in `metadata`, which accepts arbitrary key-value pairs for your own tracking. Domain context comes from Skills in the `skills` field, which supply it with progressive disclosure. A statement of what the agent does goes in `description`.
5. It persists until you delete it, because sessions are stateful. Claude Managed Agents is not eligible for ZDR (zero data retention), except for self-hosted Managed Agents under Legacy ZDR.